**Q: Our org has the new unified Claude experience, so all the MCP App features should be switched on for us, right?**

No, those are different things. The unified Claude experience, which combines chat and Cowork, is where you should test an MCP App (interactive UI that an MCP server renders in Claude). Having it doesn't establish that your organization can use every capability.

Four capabilities aren't available in every organization:

- the side panel
- entry points, which open an app from the **Artifacts** page
- app tools, which let Claude change what the app shows
- embedded websites in custom connectors

Before you build on any of these, check whether your organization has access by following the steps on that capability's documentation page.